To look up details of the Anthropic organization you administer, use the organization info call of the Claude Admin API. From a terminal, run `ant beta:organization retrieve`. Python code reaches it with `client.beta.organization.retrieve()`, available in SDK releases from August 26, 2026 on. Both send the same raw HTTP request, which is `GET /v1/organizations/me` on `https://api.anthropic.com`.